**Questions and Answers: Giving Anthropic Feedback on Claude's Safety Measures**

**Does Anthropic want to hear from users about its safety features?**
Yes. Anthropic encourages people who use Claude to reach out by email with any feedback they have on its safety measures.

**Which topics does the invitation cover?**
It covers two. The first is the measures themselves, such as the filters that may block a response from Claude. The second is how Anthropic explains those measures to users. A comment that an explanation was confusing is within scope, as is a report that a filter seemed to act in error.

**What is the feedback used for?**
According to Anthropic, user feedback plays a key role in helping it improve its safety systems. Anthropic acknowledges that the features are not failsafe and may make mistakes.

**How does open beta relate to feedback?**
Hearing from users is one of the benefits Anthropic attributes to launching new products in open beta. The other two are the chance to experiment and the chance to iterate.

**Why does Anthropic give user safety this attention?**
Anthropic's mission is to create reliable, interpretable, and steerable AI systems, and the company calls user safety core to that mission. For more background, Anthropic points readers to its core views on AI safety.